`initialize` and `cleanup` are the two lifecycle methods of `IZoomVideoSDK`, the main interface of the Zoom Video SDK for Windows. The first accepts a reference to a `ZoomVideoSDKInitParams` struct, and the second has an empty parameter list. Each returns a `ZoomVideoSDKErrors` value. The Zoom plugin's Windows API reference in anthropics/knowledge-work-plugins describes the purpose of `initialize` as "Initialize SDK (call once)".

```cpp
// Lifecycle
virtual ZoomVideoSDKErrors initialize(ZoomVideoSDKInitParams& params) = 0;
virtual ZoomVideoSDKErrors cleanup() = 0;
```